`ga4-acquisition-scope-bridge` is a skill in GA4 Skills by Automations.app, a read-only Claude marketplace plugin for Google Analytics 4 (GA4). It reconciles GA4 acquisition reports by three kinds of attribution dimension: first-user, session and event. It also diagnoses why totals for source/medium, campaign and channel answer different questions.